One workload identity federation rule can cover a whole organization in the Claude API: all current workspaces plus any added in the future. Turning that coverage off fails with a 400 error when it would leave the rule with no enabled workspace, while a rule whose sole binding is a legacy `workspace_id` keeps minting tokens. The switch for this in the beta Update Federation Rule request is the boolean `applies_to_all_workspaces`.